Tenable Hexa AI executes routine operations in seconds, according to its Claude Marketplace listing, which names asset tagging and dashboard creation as examples. The listing also says the product eliminates friction-heavy manual work. It introduces the capability with the words "Complete manual tasks with machine speed." Hexa AI is the agentic AI engine of the Tenable One Exposure Management Platform.